The xTiles plugin can bring an existing xTiles project into a Claude chat, according to its Claude marketplace listing. The listing says this works for any project and that the project arrives with its current state. The stated result is that "the next conversation starts where the work left off". This is the reverse of the plugin's other advertised direction, in which a conversation is turned into an xTiles project.